# Design note: a project assistant with Jira and Notion servers

**Goal.** An assistant running on `claude-opus-5-6` answers a team's questions from two remote Model Context Protocol (MCP) servers, one for Jira and one for Notion.

**Product choice.** Claude Platform wires up MCP differently in its two products. With the Messages API and its MCP connector (beta), the application sends `mcp_servers` and a matching `mcp_toolset` in `tools` every time it makes a request. With Managed Agents, the servers belong to the agent's declaration, while credentials arrive per session as a reference to a vault and so never appear in the agent definition. This design uses the Messages API.

**Request shape.** Because the connector supports multiple servers in a single request, Jira and Notion are both attached to each call. Should a tool produce a chart or a screenshot, the connector can get those images as well.

**Expected routing.** `claude-opus-5-6`, like the other supported models, calls a tool when the request lines up with the capability that the tool describes.

| User message | Expected handling |
| --- | --- |
| "search Jira for open bugs" | Tool call, requested explicitly |
| "what's blocking the release?" | Tool call, implied by the attached Jira server |
| "what's in my Projects database?" | Tool call to the Notion server |
| "how do Notion databases work?" | Direct answer, no tool call |

The last row differs because it asks for general knowledge about a connected service, and such questions are answered without MCP tools.

**Tuning.** If testing shows too many or too few tool calls, the team will revise the system prompt, which influences how readily MCP tools are used.